To identify the in-process teammate that is about to go idle in a Claude Code agent team, a `TeammateIdle` hook can read the common input field `agent_id`. Two conditions apply. Claude Code must be v2.1.290 or later, and even then the field is not guaranteed to appear in the JSON that the hook receives, so check for its presence before using it.